**I have an Admin API key for our organization, so I figured I could use it to create a service account through the Claude API. That should be enough, right?**

No. The Create Service Account endpoint (`POST /v1/organizations/service_accounts`, in the Claude API's beta organization endpoints) does not accept Admin API keys. It requires an OAuth access token with the `org:admin` scope. You can get one in two ways: log in from the command line, or obtain it through a workload identity federation rule. The login command is:

```bash
ant auth login --scope org:admin
```

Pass the resulting token as the bearer value in the `Authorization` header. If the account you are creating will have the `admin` role, you may also need an interactive credential, meaning a user OAuth token or a Console session.